**Re-running `./agents/setup.sh` in the Sentry triage quickstart**

`./agents/setup.sh`, when run again in Anthropic's Sentry triage quickstart, publishes agent changes with `ant apply`. If `.env` has a deployment ID, it also runs `deploy.py`, which calls `deployments.update` to re-pin the agent to the latest version. The same call resends the environment ID, `vault_ids` and the first message, because a Managed Agents deployment keeps the values it was created with. That matters after recreating a vault or environment, or after changing the org or project in `sentry-config.json`.